Searching the responses of his adoption report for anything resembling an audit record, a developer at a bicycle-rental network comes up with active users, projects, skills, and connectors instead. He wonders whether he missed a filter.

The mismatch is in the choice of API. His report calls the Claude Enterprise Analytics API, which gives Claude Enterprise organizations their engagement and adoption data: user activity, active-user summaries, and project, skill, and connector usage, plus cost and usage reports. It takes an Analytics API key with the `read:analytics` scope, created by the primary owner in claude.ai.

An organization that needs audit or compliance data should set up the Compliance API, which uses its own key types. The developer keeps the adoption report as it is and starts a separate integration from https://platform.claude.com/docs/en/manage-claude/compliance-api-access.